**Q: I parse Claude Code's `stream-json` output in a script. What reason string appears when a call is refused because the session is set to deny rather than prompt?**

Look at the `decision_reason` field. When `permissions.denyInsteadOfPrompting` is on, the Claude Code runs that emit a `permission_denied` message in `stream-json` output give this reason:

```text
no approval surface in this session; permission request denied automatically
```

The setting, which requires Claude Code v2.1.319 or later, makes Claude Code deny any tool call that would otherwise wait on a permission prompt, so that a session keeps running with nobody there to answer. The message records a refusal that has already happened. It isn't a prompt, and your script doesn't need to send a reply to it.